**Q: SSH hosts now have their own Bedrock profile. Can I delete the AWS profile from the laptops?**

Keep it. When a Claude Desktop SSH remote session on Amazon Bedrock signs in with the AWS profile on the host, the Claude Code engine uses that host profile, but three things continue to use the profile on the device: session titles, tasks, and the connection test. A passing connection test therefore reflects the device's profile, while the engine signs in with the profile of the same name on the host.

Signing in with the host's profile requires Claude Desktop 7.37095.0 or later and a Linux or macOS host.